**Code review: rolling out a required Plugin to several RBAC Groups with curl**

The script below targets a Claude Enterprise organization and calls the Set Plugin Installation Setting endpoint of the Claude Plugins API once per group. `GROUP_IDS` holds a list of RBAC Group IDs.

```bash
for TARGET in $GROUP_IDS; do
  curl https://api.anthropic.com/v1/organizations/plugins/$PLUGIN_ID/installation_settings/$TARGET \
    -H 'Content-Type: application/json' \
    -H 'anthropic-version: 2026-10-21' \
    -H "Authorization: Bearer $ANTHROPIC_API_KEY" \
    -d '{"installation_preference": "required"}' &
done
```

**Blocking: remove the trailing `&`.** It launches every request in the background, so many writes for one Plugin arrive together. The server handles them in sequence and can reply `503` to some without applying them. Without the `&`, the writes go out one at a time, which is how they should be sent.

**Blocking: handle the retry signal.** That `503` carries `x-should-retry: true`. The script should pause for a second or two and resend the write, which is safe to repeat.

**Pacing.** An organization gets 60 requests per minute, and all Plugins API requests that create, change or delete something share that allowance. A long group list needs a delay between calls, with room left for other writers.

**Reruns.** Running the script again after a partial failure is fine, because a group that already holds `required` as its own value is not changed by receiving it again.

**Credential.** Add a comment that `ANTHROPIC_API_KEY` must be an Admin API key with the `write:plugins` scope.

The URL, headers and body are correct as written.